Background compaction, often called async compaction, is a beta pattern on Claude Platform for shrinking a long Messages API conversation without pausing it. The application requests an on-demand compaction summary, keeps chatting on the full history, and swaps in the returned compaction block (the summary that stands in for the earlier messages) once it arrives. This differs from the ordinary compaction loop, which waits for the compaction response before the conversation moves on.